When health systems holding a person's records are found automatically, that person signs in to the portals one at a time and, at each, consents to the provider giving HealthEx access. EPIC sites arrive with data sets already checked, so unwanted items must be unselected, and they require picking a duration, where any timeframe is acceptable. A missing password or an unwanted set of records doesn't block connecting HealthEx to Claude: the setup, open to US Pro, Max, and Ultra users, offers Skip Records from this Provider for that case.